With an hour left at a hackathon, a student wants the shortest code that proves his page works inside a live video meeting. He would like to see the meeting's ID printed and then share what he built.

The quick start in the Zoom plugin's In-Meeting Apps guide (Anthropic's knowledge-work-plugins repository) does exactly this for a Zoom App, an app that runs in the Zoom client during meetings:

```javascript
import zoomSdk from '@zoom/appssdk';

await zoomSdk.config({
  capabilities: ['shareApp', 'getMeetingContext', 'getUserContext'],
  version: '0.16'
});

const context = await zoomSdk.getMeetingContext();
console.log('Meeting ID:', context.meetingID);

await zoomSdk.shareApp();
```

After importing `zoomSdk` from `@zoom/appssdk`, the first call is `zoomSdk.config`, which lists three capabilities and sets `version` to `'0.16'`. Next, `zoomSdk.getMeetingContext()` returns an object, and the meeting ID is in its `meetingID` field. The snippet ends by calling `zoomSdk.shareApp()`.